**Compliance API coverage of Claude Duet chats**

The Compliance API doesn't include Claude Duet chats yet. The gap covers the screenshots in those chats, such as the ones Claude takes during computer use (in beta) in Claude Duet for Mac, and it covers text from files. Cowork monitoring isn't a substitute: admins shouldn't rely on it for a record of these chats. The point applies to organizations that manage the Mac app, which is available on Team plans and on Enterprise plans in the private beta.